An `answer` of `invalid_grant` in a session's deployment log is the passing result for one of the Keycloak tests that cover workload authorization grants from a self-hosted Claude Managed Agents deployment. The administrator temporarily alters the value that normally holds the realm's issuer URL on the deployment's client, and an agent set up for testing then calls a tool. The setting being altered is the **Custom audience mapping**.